**The `limit` parameter of List External Keys**

`limit` is an optional numeric query parameter on the Claude API's List External Keys endpoint, `GET /v1/organizations/external_keys`. It sets the number of results per page. The default is 20, the minimum is 1 and the maximum is 100. The request below asks for 50 external key configs per page instead of the default.

```bash
curl "https://api.anthropic.com/v1/organizations/external_keys?limit=50" \
    -H 'anthropic-version: 2026-10-21' \
    -H "Authorization: Bearer $ANTHROPIC_API_KEY"
```